The Azure-hosted Microsoft Foundry, formally Microsoft Foundry (hosted on Azure), has seven models on which interleaved thinking is available in the Messages API: Claude Opus 5.5, Claude Opus 5, Claude Opus 4.8, Claude Sonnet 5.6, Claude Sonnet 5.5, Claude Sonnet 5 and Claude Haiku 5.5. With interleaved thinking, the model can reason about what a tool returned before making the next call or answering. In the Messages API it is on by default as part of adaptive thinking.